**How can I take someone out of one Claude Enterprise group without removing them from the organization?**

The Admin API has an endpoint for exactly that: `DELETE /v1/organizations/rbac_groups/{rbac_group_id}/members/{user_id}`. It ends the person's membership in that group, and they stay a member of their organization. Use an Enterprise Admin API key with the `write:rbac_groups` scope. A successful call returns both IDs and a confirming type:

```json
{
  "rbac_group_id": "rbac_group_01UvWxYzAbCdEfGhIjKlMn",
  "user_id": "user_01AbCdEfGhIjKlMnOpQrSt",
  "type": "rbac_group_member_deleted"
}
```

Check for `type: "rbac_group_member_deleted"` if you log the outcome. Groups are a Claude Enterprise (claude.ai) feature in the Admin API, and Claude Console organizations have no access to this endpoint.